**Small container, very large batch output**

*Our worker has little RAM, and our Claude Message Batches hold tens of thousands of requests. I planned to download the full output and then process it. Better idea?*

Stream it. Output from the Message Batches API can be large, so streaming is the recommended route over a single all-at-once download. In the Python SDK, iterating over `client.messages.batches.results(batch_id)` pulls the results file in memory-efficient chunks and hands you one result at a time. A `match` on `result.result.type` gives each outcome its own handling:

```python
import anthropic

client = anthropic.Anthropic()
batch_id = "msgbatch_01HkcTjaV5uDC8jWR4ZsDV8d"

for result in client.messages.batches.results(batch_id):
    match result.result.type:
        case "succeeded":
            print(f"Done: {result.custom_id}")
        case "errored":
            print(f"Failed: {result.custom_id}")
        case "expired":
            print(f"Expired: {result.custom_id}")
```